Where a container id goes on a follow-up Messages API request depends on whether Agent Skills are in use. With skills, the Anthropic Go SDK carries it in `OfContainers.ID`. Without skills, for instance when Claude wrote files through code execution and the next request should keep them, or on a `pause_turn` continuation, the id is passed alone through the `OfString` variant of `Container`.

```go
id := response.Container.ID // "" when the response has no container

// No skills in use
noSkills := anthropic.MessageCreateParamsContainerUnion{OfString: anthropic.String(id)}

// Skills in use
withSkills := anthropic.MessageCreateParamsContainerUnion{
    OfContainers: &anthropic.ContainerParams{Skills: skills, ID: anthropic.String(id)},
}
```